# `MessageDisplayHookInput` in the TypeScript Agent SDK

`MessageDisplayHookInput` is the input type of the `MessageDisplay` hook event in the TypeScript Agent SDK (`@anthropic-ai/claude-agent-sdk`). Beyond `BaseHookInput` and its event name, it declares five fields, none of them optional. `turn_id`, `message_id` and `delta` are strings, `index` is a number, and `final` is a boolean.

```typescript
type MessageDisplayHookInput = BaseHookInput & {
  hook_event_name: "MessageDisplay";
  turn_id: string;
  message_id: string;
  index: number;
  final: boolean;
  delta: string;
};
```